**Keeping Claude Desktop's policy beside Claude Code managed settings**

Claude Code's own managed settings displace the managed policy of Claude Desktop on third-party (3P), such as the sandbox, in Code sessions by default. To keep both, with Claude Desktop's values layered underneath, the administrator merges the policies in the deployed Claude Code settings, such as `managed-settings.json`:

```json
{
  "parentSettingsBehavior": "merge"
}
```

The common case doesn't cover a `policyHelper`, a Claude apps gateway, or server-managed settings, which behave differently. Once merged, `sandbox.filesystem.allowManagedReadPathsOnly` and `allowManagedPermissionRulesOnly` weaken `blockReadsOutsideWorkingDirectories`, so both stay out if that block matters. The key that does the merging is `parentSettingsBehavior` (Claude Code v2.1.133 or later).